# Choosing how to return to a Claude Code conversation: picker, `/resume` or a direct command

Claude Code decides the permission mode of a resumed session according to how you resume it: terminal command, `claude -p`, VS Code chat panel, session picker at launch, or `/resume`. This guide covers the interactive CLI choices.

**You want the mode you are working in right now.** Use `/resume` inside the active session, with or without an argument. The conversation you switch to takes on your current mode. One that ended in plan mode returns in plan mode instead, even after a launch with `--permission-mode` or `--dangerously-skip-permissions`, unless it was already open earlier in this run (your starting conversation, or one you left with `/clear` or `/resume`). Then it uses your current mode.

**You want to browse sessions and start as a new session would.** Use the picker, which opens with `claude --resume` alone, `claude --from-pr`, or a name matching more than one session. The selected session gets the mode that the same command line would give a new session. Only plan mode is restored, and not when you pass `--permission-mode`, `--dangerously-skip-permissions` or `--fork-session`.

**You want `bypassPermissions` again.** A direct terminal resume such as `claude --continue` doesn't bring it back; the session starts in a new session's mode. Enable it at launch with one of its launch flags, or with `permissions.defaultMode: "bypassPermissions"` in user, `--settings`, or managed settings.

**The conversation is a background session that is still running.** These rules don't apply, because they cover only conversations loaded from a transcript. The running session keeps the mode it is in when you open it.